**Q: What Bloomreach data can Claude read via Loomi Connect?**

Read access in Loomi Connect, Bloomreach's plugin in the Claude marketplace, spans two areas.

For Marketing and analytics, it covers these objects:

- projects
- customers and events
- segmentations
- campaigns
- scenarios
- reports
- catalogs
- related configuration

For Search, it covers merchandising, catalogs, categories, and performance data.

What Claude actually sees depends on who signed in through Bloomreach SSO (single sign-on). Access follows that user's existing IAM (identity and access management) permissions, so Claude reads only the data the user is already allowed to see.